# Work items in self-hosted environments (Claude API, beta)

In the Claude API, a self-hosted environment handles its tasks as work items. A work item is a single unit of work. New items enter the queue in two situations: when a session is created, and when a session that has long been dormant receives new messages. The environment worker polls for this work and executes it in a self-hosted sandbox.

To inspect one of these units, a client calls the beta Get Work Item endpoint, `GET /v1/environments/{environment_id}/work/{work_id}`. Both path parameters, `environment_id` and `work_id`, are strings, and the call returns detailed information about that one item as a `BetaSelfHostedWork` object, the resource type for work in a self-hosted environment.

An example 200 response, with placeholder values, has this shape:

```json
{
  "id": "id",
  "acknowledged_at": "acknowledged_at",
  "created_at": "created_at",
  "data": {
    "id": "id",
    "type": "session"
  },
  "environment_id": "environment_id",
  "latest_heartbeat_at": "latest_heartbeat_at",
  "metadata": {
    "foo": "string"
  },
  "secret": "secret",
  "started_at": "started_at",
  "state": "queued",
  "stop_requested_at": "stop_requested_at",
  "stopped_at": "stopped_at",
  "type": "work"
}
```

The top level carries the item's `id`, its `type` of `"work"`, the `environment_id`, and a `state`, which is `"queued"` here. The nested `data` object has an `id` and a `type` of its own, shown as `"session"`, so the outer and inner `type` values should not be confused. `metadata` holds key-value pairs, and the object also has a `secret` field. Six further fields concern the item's lifecycle: `created_at`, `acknowledged_at`, `started_at`, `latest_heartbeat_at`, `stop_requested_at` and `stopped_at`.